**Genuine software, still a way in**

Chen, a mobile developer, runs a small connector so that his desktop assistant can talk to a server on the internet. He also leaves a debugging tool listening on a local port. Both are authentic, unmodified releases, so he sees no risk.

In Model Context Protocol (MCP) terms, the connector is a local bridge, which links a stdio (standard input and output) client to a remote server. A legitimate, unmodified server or bridge can still be an attacker's way in. Local bridges have had critical flaws triggered by nothing more than connecting to a malicious endpoint. Local developer tools listening on a port have been exploited directly from a web page.

Confirming authenticity does not address vulnerabilities like these. Chen should remove the servers and bridges he no longer uses and hand the remaining ones as few privileges as possible.